While writing a teardown script for her team's weekly invoice-checking job, a platform administrator named Grace lists everything the job created and plans to retire all of it, including the agent. Next week's job would then have to set the agent up again.

In Claude Managed Agents that step is unnecessary. Agents are reusable across runs, so the one that checked invoices this week can serve next week's session too. Archiving an agent is optional, and it is also permanent, so Grace should do it only for an agent that her team has finished with.

The cleanup in the Claude Cookbook's MongoDB Atlas example follows this split. Its Python code archives the session and the environment and does not archive the agent.

```python
client.beta.sessions.archive(session.id)
client.beta.environments.archive(environment.id)
# Agents are reusable across runs; archiving is optional and permanent.
```